# How to Build the First Line of a Prompt for Claude

These steps follow the clear and direct prompting technique taught in the Claude Academy course "Claude with Amazon Bedrock." A well-built opening line gives Claude three pieces of information: what action to take, what to create, and which key constraints apply.

1. **Choose the action.** Pick the verb that names what Claude should do and put it first.
2. **Name the output.** State the thing you want created.
3. **Add the key constraints.** Include the limits that shape the output.

Take the line "Generate a one-day meal plan for an athlete that meets their dietary restrictions." Step 1 supplies "generate." Step 2 supplies "a meal plan." Step 3 supplies three constraints: the plan covers one day, it is for an athlete, and it takes the athlete's restrictions into account.

The same steps repair a vague request. Suppose the draft is "I need to know about those things people put on their roofs that use sun - those solar panel things, I think they're called." Working through the list yields the course's version: "Write three paragraphs about how solar panels work." The verb is "Write," the output is three paragraphs, and the subject is how solar panels work.

The course reports a measured result for this kind of edit. In its meal-plan example, restructuring just the opening line lifted the evaluation score to 3.92 from a starting value of 2.32.